**Entering a port, key file, or `-J` when connecting Claude Desktop over SSH**

A custom port, user, or key file can be typed as a whole `ssh` command when you add an SSH connection in Claude Desktop:

```
ssh -p 2222 -i ~/.ssh/id_ed25519 dev@build.example.com
```

Options beyond those three, `-J` among them, can't be passed this way. Put them in a `Host` entry in `~/.ssh/config` and enter the entry's name, for example `devbox`. A plain address like `dev@build.example.com` works as well. All of these forms go in the dialog's **SSH host** field.